# Two levels of project control in Claude Desktop on 3P

Administrators of Claude Desktop on 3P (the app running in third-party mode) govern projects through two boolean managed-configuration keys. The first decides whether projects appear at all, and the second decides whether Claude coordinates them.

**Projects.** `projectsEnabled`, labeled "Allow projects" and available since version 4.4212.0, lets users group chats and tasks into projects. Switching it off hides projects without deleting them, and they return when the key is on again. In the meantime their tasks and chats appear ungrouped, and **Free up space** deletes old ones along with the files that Claude saved in them. Work in progress is treated unevenly. A task that is open in a project keeps working, but on the user's own computer the chat that starts a project's tasks accepts no messages.

**Coordination.** `projectCoordinatorEnabled`, labeled "Project coordinator" and available since version 18.57950.1, lets Claude coordinate the organization's projects, working across threads, files, and repositories. It depends on the first key, because `projectsEnabled` must also be on. Where `autoModeEnabled` is set as well, project chats and their threads normally run in Auto mode, unless a user chooses a different mode.

Turning off only the coordinator leaves people with their projects and tasks. Project chats become read-only: they can be read, but no messages can be sent there. **Free up space** then removes a thread's files together with the thread.

Neither key halts scheduled work. With projects off, a scheduled task in a project continues even if that project was paused, and the same holds with the coordinator off. Stopping all scheduled tasks takes a third key, `scheduledTasksEnabled`, which has to be turned off separately.